**One AWS setup, two kinds of workload**

*Hi all! We're building a long-running chat app plus some hosted agents on Claude Platform on AWS. Can both get their history summarized automatically, and which models can we pick from?*

Yes to both. Compaction, which swaps older context for a summary, is in beta on Claude Platform on AWS for the Messages API (opt-in, through a `compact_20260112` edit) and for Managed Agents (always on). Either product supports Claude Fable 5.2, 5.1 and 5, Claude Opus 5.6, 5.5, 5, 4.8, 4.7 and 4.6, Claude Sonnet 5.6, 5.5, 5 and 4.6, and Claude Haiku 5.5. Managed Agents adds Claude Haiku 4.5.

The Claude Mythos family is the gap: none of its models is listed for compaction on Claude Platform on AWS.